**Q: We just hired two people halfway through our billing period and I want to get them onto our Claude Team plan today. I figured the extra cost would just show up on next month's invoice. Right?**

No, the charge comes right away. When you add members to a Claude Team plan, or upgrade existing seats (for example from Standard to Premium), your organization is charged immediately. The amount is prorated, meaning it covers only the part of the period that remains. On a monthly plan that is the days left in the current billing cycle, and on an annual plan seat upgrades are prorated for the days left in the subscription year. Expect the charge on your payment method the day you make the change.